`modelcontextprotocol.io/related-task` is the `_meta` key that carries a task ID in the example `tasks/get` and `tasks/result` messages of the Model Context Protocol (MCP) proposal SEP-1686, created on 2025-10-20. It appears in both the requests and the responses, with an object holding `taskId`:

```json
"_meta": {
  "modelcontextprotocol.io/related-task": {
    "taskId": "786512e2-9e0d-44bd-8f29-789f320fe840"
  }
}
```

It differs from `modelcontextprotocol.io/task`, the key used by the request that creates a task. SEP-1686 is a historical record of the experimental tasks feature in the `2025-11-25` specification and leaves out later protocol changes.